`cypress-explain` is a skill included in the Cypress plugin for Claude, which appears in the claude.com marketplace. It explains Cypress tests, both E2E (end-to-end) tests and component tests, and it answers questions about Cypress use and behavior. Its description says to use it when the user asks, for example, how a test works or how Cypress works.